John Albert, a business development rep at Anthropic, tells teams to "Write feedback back into the skills." In his August 7, 2026 article he says that when a rep dismisses a hook or corrects a draft, the rep should have Claude record the reason in the skill so that it doesn't make the same mistake again. His team's Salesforce-update skill does something similar, recording why he edited or rejected a proposed update.